**Q: Someone told me the Claude Code keyboard shortcut for changing effort is different in Apple Terminal. True?**

True. Claude Code 2.1.354 added Shift+Up/Down to set effort, and in Apple Terminal the equivalent is Ctrl+X followed by = or -.

The shortcut has limits. On clouds it works for the newest models only. It isn't available on the Claude apps gateway, or on the Claude API with telemetry turned off. The changelog ties the addition to GitHub issue anthropics/claude-code#61904. Claude Code also has the `/effort` command for setting the level.